Memory in a self-hosted Claude Managed Agents session (beta) exists in two places. Anthropic hosts the memory store along with its version history, and your sandbox holds a temporary working copy. The worker maintains that copy for as long as it serves a session with the store attached, sends changes back by syncing, and removes it when its work on the session ends. In the sandbox's filesystem, the copy lives under `/mnt/memory/`.